**Three kinds of revocation in the Compliance API activity feed**

The Compliance API endpoint `GET /v1/compliance/activities` lists the compliance activities of the authenticated tenant. Several activity types end in `_revoked`, and they describe different things being taken away.

The simplest is `session_revoked`, returned as a `SessionRevoked` object. It records that a user revoked a specific session. Its only fields are those common to activities in the feed: `type`, `actor`, `id`, `created_at`, `organization_id` and `organization_uuid`.

A session share is revoked through a separate type, `session_share_revoked`. It belongs to a family of three with `session_share_created` and `session_share_accessed`, and every member of that family has a `share_id` string that is optional and nullable. The revocation record adds `reason`, an optional, nullable string that explains why the share was revoked. The creation record has its own extra field, `access_level`, an optional, nullable string holding the level of access granted for the share.

The third kind concerns Claude in Slack. A `slack_workspace_claim_revoked` activity, returned as a `SlackWorkspaceClaimRevoked` object, means that a Slack workspace or an Enterprise Grid organization was disconnected from the organization. Its `slack_team_id` is required and holds one of two things: a Slack team id when `scope` is `workspace`, or an Enterprise Grid org id when `scope` is `enterprise_grid`. Read `scope` to tell them apart and never rely on the prefix of the value, because legacy workspaces exist whose team ids begin with E. The scope also shows how far the revocation reached: `workspace` covers one Slack workspace, and `enterprise_grid` covers every workspace in the Grid organization.